**`sshHostAllowlist`**

`sshHostAllowlist` ("SSH host allowlist") is a string-array key in Claude Desktop on 3P (third-party) managed configuration, supported since version 1.40609.0. It turns on SSH sessions in Code for the listed hosts, and `*` allows any host. When it is unset, SSH sessions are off unless the device's Claude Code managed settings list hosts. The app may forward the session's inference credential to the SSH host, though no AWS sign-in or Google credentials file. With `otlpEndpoint`, your collector endpoint and headers are added.